**What to do with baseline cases that score zero**

*Several cases in my baseline eval scored 0. Count them as failures and move on?*

Triage every one of them first. For each zero-scoring baseline case in your Claude app's eval, decide whether it is a harness error (the runner failed) or a grader verdict (the grader judged the output and gave it zero). Read the per-case error field or the errors sidecar file, wherever your runner records failures. Then exclude the harness-error cases from the scored denominator. Complete this before round 1 of hill-climbing, where you begin changing the app and re-running the eval. Sampling is not enough here, because each zero needs its own classification.